**New to tool use here. Claude's turn paused in the middle of a tool call. Should I try to parse the partial input and run it? And what about the calls that did finish?**

Don't parse or run the incomplete call. With Resumable Messages, a Claude API beta enabled by the `resumption-2026-10-08` header, a turn can pause inside a call to a client tool, meaning a tool that your own code executes.

The finished calls have to wait as well. While the turn is paused, send each complete `tool_use` block back together with the other complete blocks when you resume, and attach no `tool_result`. You run the tools later, once a response arrives with `stop_reason` set to `tool_use`.